**Isolating work in a git worktree**

For isolated work, Claude in a TypeScript Agent SDK session can create a temporary git worktree and move into it. The tool for this is `EnterWorktree`. If the worktree already exists, passing its location as `path` makes the tool switch into it instead of creating another:

```json
{ "path": "<existing-worktree-path>" }
```

The input type `EnterWorktreeInput` also has an optional `name` string, which cannot be combined with `path` in the same call.